The SDK poller is one of three launch methods for running one sandbox per session with Claude Managed Agents self-hosted sandboxes (beta). In that pattern, each session that targets your self-hosted environment gets a separate sandbox on infrastructure you control, where the agent's tool calls execute. The other two methods are a spawn script and, on Kubernetes, the Helm chart.